**Who to ask before the new tunnel host can start**

One step in adding a Docker Compose host to a Claude Enterprise MCP tunnel involves another person. Someone who is an Owner or Primary Owner has to supply a token that carries the new host's name. It isn't among the four items copied from the host that was set up first. This is the connect token, and its place is the file `data/connect-token`, written from the deployment directory.